"Model IDs and versioning" and "Model deprecations" are two Claude Platform pages with separate jobs. The first, at https://platform.claude.com/docs/en/about-claude/models/model-ids-and-versions, explains how model IDs, aliases and pinned snapshots work. The second, at https://platform.claude.com/docs/en/about-claude/model-deprecations, lists the lifecycle status and the retirement commitment of each Claude model, including legacy ones such as Claude Opus 4.8.